The MCP Governance Working Group stewards governance documentation for the Model Context Protocol project, but its authority to land changes has two exceptions. One is any page whose assigned owner sits outside the group. The other is the set of Working Group and Interest Group charter pages that CODEOWNERS gates to Core Maintainers. On these pages the Governance Working Group collaborates more tightly with the owner: it proposes changes and does not land them.